**I'm writing the internal FAQ for our help desk, first time touching Claude billing. Which parts of the experience happen on the customer's side that I should cover?**

Plan for three topics. When an application uses Linked billing in Claude Platform OAuth, its customers see an approval page, spend caps, and emails. Give each one its own FAQ heading, because staff who know what customers are looking at can support them better. A ticket that says "I got an email about this" or "what is this cap?" then has an obvious place to start.

Put a date on the FAQ and review it periodically. Claude Platform OAuth is a Beta Service, meaning prerelease software. Its endpoints, parameters, and behavior can change during the beta, and it might not be suitable for production use.